The finance operations head at a wholesale business wants someone to confirm each payment Claude submits through a managed MCP server, with no way to approve once and forget about it. In Claude Desktop on 3P (third-party), her administrator sets that tool to `"ask"` in the `toolPolicy` (the per-tool approval setting) of the server's `managedMcpServers` entry. The tool name here is an example:

```json
"toolPolicy": {
  "submit_payment": "ask"
}
```

Every call that Claude makes to the tool now needs approval, and the prompt offers no approval lasting for the session or longer. One gap deserves attention: a plugin's hook can answer the approval prompt in the user's place. To close it, the administrator turns off user hooks, so that only the hooks provided by the organization's Claude Code managed settings run.